**Do I have to write the browser agent loop myself?**

*I'm wary of hand-coding the whole cycle of receiving Claude's browser calls, running them, and sending results back. Is there a higher-level starting point in Python or TypeScript?*

Yes. The Python and TypeScript SDKs for Claude include a browser toolset class, currently in beta, for use with the browser use tool (`browser_toolset_20260801`). It needs a driver, the code that controls the browser, and you have two ways to get one: begin from a partner's driver, or write your own in Python or TypeScript. The SDK then runs the loop, along with whatever checks you configure. The browser itself still runs on your side. Handling the tool calls yourself remains an option.